Mei, a treasury analyst at a biotech startup, drafted a long paragraph describing her company's board slides: where titles sit, how tables look, which colors go where. She planned to paste it into Claude Cowork so the new variance slides would resemble the old ones, and she kept finding details she had missed.

A shorter route is to give Claude Cowork the real deck. Mei puts last quarter's file, such as `Q4-board-finance.pptx`, in the working folder that Cowork reads from, and adds one instruction to her prompt:

```
Match last quarter's deck layout and write the .pptx to the close folder.
```

The actual deck then serves as the example, in place of a written description of the template. If the deck lives in a shared FP&A folder, the Google Drive connector can pull it.